**`__SYSTEM_PROMPT_DYNAMIC_BOUNDARY__` in Claude Code**

`__SYSTEM_PROMPT_DYNAMIC_BOUNDARY__` is a line that can appear in the text passed to Claude Code's `--system-prompt` option. Version 2.1.275 improved prompt caching for system prompts containing it: the text above the line is now cached globally. The SDK's array form already received that global caching.

```
__SYSTEM_PROMPT_DYNAMIC_BOUNDARY__
```